At what point does an MCP request become readable after entering your network through an MCP tunnel on Claude Platform, a feature in research preview? Not at cloudflared: although the connector runs inside your network, it handles ciphertext only, as do Cloudflare's tunnel edge servers before it. The payload stays wrapped in inner TLS, which starts at Anthropic's back end, until that session is terminated. The component that terminates it, and so the earliest one to see the payload, is the proxy.